A developer at a car-wash franchise is tempted to tack an access key onto the end of a tool server's address, having found nowhere else in the agent's definition to put it.

The key doesn't go there. In Claude Managed Agents, authentication for an MCP (Model Context Protocol) server stays out of the agent. An `mcp_servers` entry carries three things: `type`, `name` and `url`. Credentials for that URL are kept in a vault, a separate store for them, and a session attaches the vault through `vault_ids`. In the Python SDK's `client.beta` namespace:

```python
# On the agent: the server only, no auth
mcp_servers = [
    {"type": "url", "name": "my-tools", "url": "https://my-mcp-server.example.com/sse"},
]

# On the session: the credentials
session = client.beta.sessions.create(
    agent=agent.id,
    environment_id=environment.id,
    async_tools={"type": "enabled"},
    vault_ids=[vault.id],
)
```

`vault_ids` is a list, so a session can attach one vault or several.